A developer at an insurance-claims company sends photos of damaged cars to Claude. While investigating an odd answer, she opens the trace hoping to view the photo that was submitted, and finds only a short label where the picture should be.

That label is how Claude API and Anthropic SDK OpenTelemetry spans record such blocks. Message attributes follow the OpenTelemetry GenAI conventions, with named parts for text, tool calls, tool results and thinking. Any other content block becomes a part named after the block's `type` with the prefix `anthropic_`. An `image` block therefore shows up as `anthropic_image`. The part has no other fields, so the span tells her that the message contained an image but holds none of its data. To see the photo, she has to get it from somewhere other than the span.